**Workspace trust inside a git repository (Claude Code)**

Workspace trust, when you start Claude Code in a repository, is keyed on the git repository root. It applies wherever in the repository you run `claude`, with one exception: a git repository nested inside, such as a submodule, isn't covered. Switching branches leaves the repository trusted. In a worktree of a standard clone, Claude Code uses the root of the main checkout.